**Self-hosted sandboxes compared with self-hosted Claude Managed Agents**

"Self-hosted sandboxes" names a narrower arrangement than "self-hosted Claude Managed Agents". With self-hosted sandboxes, the sandboxes are the only part that you host, and Anthropic runs everything else. Because Anthropic is running Managed Agents in that case, it stores session transcripts (session histories) until you delete them, and legacy zero data retention (Legacy ZDR) doesn't cover those transcripts. With self-hosted Managed Agents, you run the server and its database as well as the sandboxes, and you store the transcripts.